# Migration note: billing customers with their access tokens instead of the operator service account

Our app uses linked billing, a beta feature of the Claude API in which a customer's Claude organization pays for requests that the app sends. Until now we authenticated as the app's operator service account and set `bill_to: "user_profile"` in `billing_policy`. We turned off operator-only authentication, so only a customer's own OAuth access token can bill them. Endpoints, parameters and behavior can change during the beta.

**The profile header becomes optional.** Under the service account, each request with `bill_to: "user_profile"` had to carry the customer's user profile ID in `anthropic-user-profile-id`, or it failed with 400 `user_profile_required`. A request made with the customer's access token doesn't need that header.

**A profile that we still name has to match the token.** Customer A's token paired with customer B's profile returns `400 invalid_request_error` with no error code.

**The beta header follows `billing_policy`.** Every request that sends `billing_policy` needs the `user-profiles-billing-2026-10-01` beta header, and no other request does. Sending the field without the header gives a `400 invalid_request_error` with no code.

**The service account stays for our own traffic.** A customer's token combined with `bill_to: "self"` is rejected with a `400 invalid_request_error`, again with no code. Anything that we pay for goes out as the operator service account.

**Some endpoints refuse customer tokens.** Message Batches is one: the response is a `403 permission_error` with no code, and the fix is to call it as the operator service account. The same status and type can also mean that Anthropic doesn't bill our organization directly, so it can't bill customers on our behalf. That case calls for billing customers from an organization that pays Anthropic directly.